`memory_sync_interval` is a setting for memory stores in the self-hosted sandboxes of Claude Managed Agents, and its companion setting is `memory_sync_deletions`. Memory stores in this setup involve `ANTHROPIC_WORK_SECRET` as well. That name should not be confused with `ANTHROPIC_ENVIRONMENT_KEY`, a different identifier that self-hosted sandboxes (those using `config: {type: self_hosted}`) also use.